# Design note: `availableModels` and Claude Code teammates

In Claude Code's experimental agent teams, a lead session spawns teammate sessions, and each teammate's model is settled in two stages.

**Stage one, selection.** The first applicable source wins: the model named in the spawn prompt, then the `model` of the subagent definition the teammate came from (`inherit` means the lead's model), then `CLAUDE_CODE_SUBAGENT_MODEL` if it isn't `inherit`, then the lead's current model. A model set by an installed mod's `agent.spawn` hook stands in for the first source.

**Stage two, allowlist check.** The selected value is compared with any `availableModels` allowlist. A blocked value leads Claude Code to substitute another model, and which one depends on the value and the provider.

- *A family alias such as `opus`, on the Anthropic API or Claude Platform on AWS:* the teammate runs on the newest version of that family that the allowlist permits.
- *Everything else:* the teammate runs on the lead's model. This covers blocked values that aren't aliases, aliases whose family has no permitted version, and aliases on providers with provider-specific model IDs, where family substitution doesn't operate. When `CLAUDE_CODE_SUBAGENT_MODEL` is set, Claude Code tries that model before the lead's, under these same rules.

One consequence is that the same blocked alias can resolve differently by provider: it stays within the family on the Anthropic API and falls back on a provider with its own model IDs.

**Effort.** By default, a teammate on the lead's model takes the lead's effort level. Split-pane teammates, which run in their own tmux or iTerm2 panes, have received it from v2.1.186 onward. Before that version the lead's session effort did not reach them.